**Onboarding a teammate to Claude Platform on AWS. I planned to invite them and generate a key in the Claude Console, then track their Claude Code use there. Will that work?**

That plan needs changes, because the Claude Console for Claude Platform on AWS has no **Members**, **API keys**, or **Claude Code** page. Each job is done somewhere else:

- **Access:** AWS IAM manages it, so you give your teammate access through IAM rather than an invitation.
- **API keys:** manage them in the AWS Console, under **Claude Platform on AWS → API keys**.
- **Claude Code:** its usage appears on the Claude Console's general **Usage** page instead of a dedicated screen.